Ms. Okafor's students hand in their lab reflections as posts on a Padlet board, but the marks have to end up in the school's course system. Typing each score in a second place takes up her planning period.

With the Padlet connector for Claude, she can grade student submissions and then sync the grades to a connected LMS, or learning management system. Canvas and Schoology are two examples of such systems. The sync runs via LTI, a standard for linking learning tools to an LMS, and the grades go to an LMS that is connected.

The connector works through her own Padlet account, so it can see and change only what she could see and change in Padlet herself.